CI runners and remote sessions are ephemeral, so files written only to them may not outlast the run. An eval hill-climbing loop for a Claude app (the `/claude-api hillclimb` workflow of change, run and score) handles this by keeping an additional copy of its records on storage that outlives the environment. What gets copied is the per-round `vN/` directory, for each round the loop completes.